**Q: Our forward proxy doesn't intercept TLS. Surely its usual byte cap and connection timeout are fine for a Claude Enterprise MCP tunnel?**

No. The rule covers every forward proxy that carries an MCP tunnel's connection to Anthropic, whether or not it inspects TLS: the proxy must set no time limit and no size limit on the connection. Both limits have to be absent, so removing the timeout and keeping the byte cap doesn't meet the requirement.

Ask your network team for the required forward proxy settings, and name these two limits in the request. If the tunnel stack is already running, also ask them to keep the direct route to Anthropic open until you've checked that the tunnel client uses the forward proxy.